A QA analyst named Grace writes a Windows batch file to launch Claude Code with a ready-made request. She puts the address in quotes right after `start`, and the session does not launch.

The cause is how `cmd.exe` works: `start` treats its first quoted argument as a window title. To open a Claude Code deep link (a `claude-cli://` URL that starts a terminal session), Grace passes an empty title before the URL:

```cmd
start "" "claude-cli://open?repo=acme/payments&q=review%20open%20PRs"
```

In PowerShell, she uses `Start-Process`, which passes the URL to the registered handler:

```powershell
Start-Process "claude-cli://open?repo=acme/payments&q=review%20open%20PRs"
```

Both commands depend on Claude Code having registered its `claude-cli://` handler on the machine. On success, a new terminal window opens with Claude Code running and the prompt pre-filled.